Tomás maintains a small script that sends product descriptions to the Claude API for an online furniture shop. He has been reading help articles in his browser for twenty minutes, none of them covers his question, and he now wants to write to someone at Anthropic. He scrolls around looking for a contact link.

The control that he needs is a message icon, and it sits in the bottom right of the Claude Help Center, the site at support.claude.com that he already has open. Clicking that icon is how a Claude API user contacts Anthropic's Support team from the Help Center. Tomás could also reach the team through "Get help" in his Claude Console account, but the icon is closer to where he is.